**Q: I've been coding for years. Surely brainstorming with Claude is only worth it on the occasional big project?**

The author of "A field guide to Claude Fable 5" (claude.com, July 6, 2026) does it far more often, starting almost every coding session with an exploration or brainstorming phase. The purpose is to define the project's scope with intent and avoid setting it too narrow or too wide. In the author's experience, Claude Fable 5 often finds high-value approaches the author would have missed, though it sometimes misses the forest for the trees. One example prompt describes users churning after onboarding and asks Claude to "brainstorm 10 places we could intervene, from cheapest to most ambitious."